**HIPAA Implementation Guide, eligibility table and PHI guidelines**

Three references supplement the signed Business Associate Agreement (BAA), which remains the official source of truth, when protected health information (PHI) is about to go through a Claude API feature:

| Reference | What it provides |
|---|---|
| HIPAA Implementation Guide (`trust.anthropic.com/resources`) | Covered features, with detailed configuration and compliance requirements |
| Feature eligibility table | Whether each listed feature is eligible for HIPAA readiness |
| PHI handling guidelines | Features that restrict where PHI can appear |

Review them before any PHI is sent.